A head of developer training finds that new hires take a long time to learn the house conventions, and that code from different teams looks inconsistent. She asks whether company standards can be built into a coding assistant.

Bristol Myers Squibb (BMS) did this with Claude Code. Anthropic's case study "Speeding up new medicine discovery" reports that BMS codified its design patterns and technical stack into Claude Code by two means, Skills and MCP integrations. The reported results were improved output consistency and faster developer onboarding. At the time of the case study, BMS was exploring how to extend this model beyond developers, to help scientists, manufacturing teams and sales representatives ramp up faster and focus on higher-value work. That extension was described as under exploration, not as finished.